**Getting paragraphs when a picture was wanted**

Yesterday Claude drew a neat diagram for Tomasz, an apprentice electrician studying for an exam. Today, in the same desktop app, he asked how a two-way lighting circuit works and received only text. He suspects something is broken.

This is a known limit. Custom visuals, the diagrams and charts that Claude builds inline in a conversation on web and desktop, are in beta. Their quality and complexity vary, and Claude may not always choose to generate a visual when one is expected.

The remedy is to rephrase and ask for the visual outright. Tomasz can write, "Show me a diagram of how this works." For a set of numbers, "chart this for me" does the same job. Because the feature is in beta, today's diagram may also be simpler or more elaborate than the previous one.